**Which Admin API areas can I reach without the beta path?**

*I script rate limits and service accounts through `client.beta.organization`. Did those graduate, or only basics like members?*

Both of yours graduated. On September 30, 2026, Admin API methods for ten areas came out of beta: organization info, members, invites, workspaces, API keys, rate limits, service accounts, workload identity federation, customer-managed encryption keys, and compliance settings. In the Claude SDKs released that day (Python SDK 1.10.0 and TypeScript SDK 0.130.0 among them) the methods became callable under `client.organization`, and in `ant` CLI 1.37.0 under `ant organization`. Those releases also kept `client.beta.organization` and `ant beta:organization`, so the upgrade itself didn't remove the path that your scripts use.